Kwame is writing a dashboard for his brewery's overnight inventory job and must show whether the agent's graded work passed, is being redone or stopped for another reason.

A Claude Managed Agents outcome, a task graded against a rubric, reports one of five values in `span.outcome_evaluation_end.result`:

- `satisfied`: the session goes idle.
- `needs_revision`: a new cycle starts.
- `max_iterations_reached`: one final acknowledgment turn runs with no further evaluation, then the session goes idle.
- `failed`: the rubric is fundamentally mismatched, and the session goes idle.
- `interrupted`.

Three of these end in idle, so idleness alone does not tell Kwame that the work passed. He has two ways to read the value. He can stream `span.outcome_evaluation_end` events, or he can poll `GET /v1/sessions/:id` and read `outcome_evaluations[].result`.